**Q: If I delete my Claude account, does my profile page stay up so people can still find it?**

No. Deleting your Claude account also removes your Claude profile, the page at claude.ai/u/your-username where you share artifacts you've made. Each account has one username, which is tied to the account you chose it on and can't be transferred, so you can't move it to another account before deleting. A plan change works differently: you keep your username, and a public profile stays public. Claude profiles and usernames are in beta on Ultra plans.